A courier-dispatch system has Claude pull a street address out of each message. The code chained onto the reply then waits on a slow mapping service. Under load, unrelated calls slow down too.

Callbacks chained with `thenApply` run on the Anthropic Java SDK client's completion executor, which has up to 64 threads by default, and waiting callbacks can fill it. For callbacks that block, the latest version of the SDK has a `completionExecutor` builder method that accepts the application's own executor:

```java
AnthropicClientAsync client = AnthropicOkHttpClientAsync.builder()
    .fromEnv()
    .completionExecutor(Executors.newVirtualThreadPerTaskExecutor())
    .build();
```

Virtual threads need Java 21 or later. If the dispatch system runs an earlier Java version, it passes `Executors.newCachedThreadPool()` in that position. The executor should belong to this client alone, since closing the client shuts down an executor that is an `ExecutorService`.